If a mapped process seems to skip something between one step and another, ask Claude what is missing there, and it places suggestions on the board for your review. If the layout no longer fits, request a timeline or a regrouping by theme. Both kinds of help are part of working with Claude in Claude Whiteboards, the shared board feature currently in beta.